Who fixes a Human Review error on a workspace save depends on its cause. For Enterprise Frontier Safeguards (in beta), missing approval to turn off Anthropic Human Review is solved by an Organization Admin accepting the terms, or by asking your Anthropic account team when no terms are offered. If approval and policy are both fine, a page reload and another save come next, with the account team as the fallback for a repeat. A policy requiring the review must be changed by an admin; in that state, the feature's card might read **Ineligible**.